**A chime from across the room**

Felix edits podcast episodes on his Mac while Claude Code writes batch-conversion scripts in a Warp window behind his audio software. Warp gives him no desktop notification from Claude Code, and he would rather hear a short chime anyway.

A Notification hook in Claude Code runs a command when Claude needs attention. This entry in `~/.claude/settings.json` uses `afplay` to play a macOS system sound:

```json
{
  "hooks": {
    "Notification": [
      {
        "hooks": [{ "type": "command", "command": "afplay /System/Library/Sounds/Glass.aiff" }]
      }
    ]
  }
}
```

The nesting matters: `Notification` holds a list, and the object in that list has its own `hooks` list containing the command. This example is for macOS. Hooks themselves work in any terminal, and they run alongside Claude Code's built-in notification instead of replacing it.